**A roof simulation is pending and the recap was blocked**

A solar installer's design assistant has an async shading simulation in progress when its conversation hits the token trigger. The chat is a message thread on the Claude API using threshold compaction (beta headers `message-threads-2026-08-12` and `compact-2026-01-12`). The response shows a `compaction` block with `content: null` and `stop_reason` `"refusal"`.

Send the full conversation without `thread`. That is the option for this combination: resending the same request might be refused again, and a thread started from a hand-written summary wouldn't contain the simulation call. The full conversation keeps the call, so its later results have something to answer.

Leaving out `thread` is also a general fallback whenever a thread's compaction returns no summary. It brings one extra freedom: the request accepts `instructions` on the `compact_20260112` edit, which a thread request does not allow.